A coffee roastery runs its blend-planning agent from a cron job, and the job needs a dependable signal for when to stop listening and let the process end.

The Python reference custom tool loop for Claude Managed Agents (beta namespace, Python 3.11+, `anthropic` 2.19.0+) has two normal exits. One is checked on connecting: `(await sessions.retrieve(session.id)).status == "terminated"`. The other is a finished turn, tracked with a flag while matching on `event.type`:

```python
case "session.status_idle":
    done = event.stop_reason.type != "requires_action"
case "session.status_running" | "user.message" | "user.define_outcome":
    done = False
```

An idle event with `requires_action` leaves the turn open, and any of those three later events resets `done`. When the loop exits, it cancels every task still open, prompts and tool runs alike. The roastery must send its `user.message` before starting the loop, because the loop reads history first and ends at once if the last turn there is over.